`--mcp-config` and `--allowedTools` can be used together in the `claude_args` input of the Claude Code Base Action (`anthropics/claude-code-base-action`). The first supplies the MCP configuration and the second lists the allowed tools. In the README's example, an MCP server's tool is allowed under the name `mcp__server-name__custom_tool`, next to `Bash(git:*)` and `Read`:

```yaml
- name: Run Claude Code with MCP and custom tools
  uses: anthropics/claude-code-base-action@beta
  with:
    prompt: "Access the custom MCP server and use its tools"
    claude_args: |
      --mcp-config "mcp-config.json"
      --allowedTools "Bash(git:*),Read,mcp__server-name__custom_tool"
    anthropic_api_key: ${{ secrets.ANTHROPIC_API_KEY }}
```